"Introduction to Claude Cowork" is a Claude Academy course on delegating multi-step work to Claude in Cowork. Learners see how to set up workspaces, give Claude context, run task loops, and use plugins for research, documents and browser tasks. It consists of 14 lessons and 1 quiz, with a length of 2.5 hours.